For progress updates, the beta Claude Platform feature that shows the short notes Claude writes between tool calls, zero data retention (ZDR) eligibility is granted with a caveat. The feature is eligible for ZDR, and restrictions apply to Covered Models. Its display setting on the Messages API is `thinking.display` set to `"updates"`, sent with the `thinking-display-updates-2026-08-18` beta.